**I was going to pick a tiny plateau threshold so that my Claude app's eval loop squeezes out every last gain. Any downside?**

Yes, the stop rule quits meaning anything. In the `/claude-api hillclimb` workflow, that threshold is called delta: an "until plateau" run ends after the target improves by less than delta for at least three rounds in a row. Delta has to sit above the eval's noise floor, which is the variation in score that shows up without any real change and which gets measured before the loop starts. A threshold finer than the eval can resolve never fires honestly, since noise alone moves the score by more than that amount. Measure the noise floor first, then set delta above it.